Planning a short pilot, a support director at an app maker wonders whether two weeks is long enough to see any change from an AI tool. Anthropic's case study of Assembled describes one such early result. An unnamed leading consumer software company used Assembled Assist, the AI agent and copilot that relies on Claude, and in its first two weeks saw material improvement in both average handle time per case and CSAT, a customer satisfaction measure. The case study gives no percentages for those gains. It adds that the company planned to automate at least 25% of all support tickets as part of a company-wide growth push. That 25% was a plan at the time of the case study, not a reported result.